`stopEarlyAndCollect()` is a function in the Zoom plugin's Comprehensive Network Diagnostic Pattern example that ends a Zoom Probe SDK network diagnostic early and keeps its results. It works in three steps on the `prober` instance. First it awaits `prober.stopToDiagnose()` and stores the partial result, next it calls `prober.cleanup()`, and last it returns that partial result.

```javascript
export async function stopEarlyAndCollect() {
  const partial = await prober.stopToDiagnose();
  prober.cleanup();
  return partial;
}
```